`is_error` applies to client tools only, the Claude API tools that your code executes. Set it to `true` on the `tool_result` block in two situations: the tool threw an error while running, or Claude's call was invalid, for example because a required parameter was missing. Server tools, which Claude runs internally, are outside its scope, and you never send `is_error` results for them.